# How to use a client tool in a Message Batch request

A client tool is a tool that your own code runs on the model's behalf. In the Claude API's Message Batches API, you define it in the optional `tools` array inside each request's `params`.

**1. Define the tool and create the batch.** A definition has a `name`, a `description` (optional but strongly recommended) and an `input_schema`, the JSON schema for the `input` that the model will produce.

```bash
curl https://api.anthropic.com/v1/messages/batches \
    -H 'Content-Type: application/json' \
    -H 'anthropic-version: 2026-10-21' \
    -H "Authorization: Bearer $ANTHROPIC_API_KEY" \
    -d '{
      "requests": [{
        "custom_id": "sp500-lookup",
        "params": {
          "model": "claude-opus-5-5",
          "max_tokens": 1024,
          "messages": [{"role": "user", "content": "What is the S&P 500 at today?"}],
          "tools": [{
            "name": "get_stock_price",
            "description": "Get the current stock price for a given ticker symbol.",
            "input_schema": {
              "type": "object",
              "properties": {"ticker": {"type": "string"}},
              "required": ["ticker"]
            }
          }]
        }
      }]
    }'
```

**2. Collect the results after processing ends.** Only then does the `MessageBatch` object specify `results_url`, which points to a `.jsonl` file. The order of results may differ from the order of requests, so find this one by its `custom_id`, `sp500-lookup`.

**3. Look for a `tool_use` block.** With `tools` included, the response may contain one:

```json
{"type": "tool_use", "id": "toolu_01D7FLrfh4GYq7yT1ULFeyMV", "name": "get_stock_price", "input": {"ticker": "^GSPC"}}
```

**4. Run the tool.** Call your `get_stock_price` function with the generated input, `{"ticker": "^GSPC"}`.

**5. Return the result if you want the model to see it.** This step is optional. Send a `tool_result` block in a subsequent `user` message, and copy the `id` of the `tool_use` block into `tool_use_id`:

```json
{"role": "user", "content": [{"type": "tool_result", "tool_use_id": "toolu_01D7FLrfh4GYq7yT1ULFeyMV", "content": "259.75 USD"}]}
```